**Which PHP SDK version for an older Claude model on Bedrock?**

*We still depend on a pre-4.7 Claude model on Amazon Bedrock. I was about to upgrade the PHP package to the latest 1.x, on the theory that newer is always safe. Any catch?*

Hold off on that upgrade. Starting with 1.0.0, `anthropic-ai/sdk` sends API version `2026-10-21`, and Bedrock accepts that version only for Claude 4.7 and later. A model older than Claude 4.7 on Bedrock therefore needs the 0.x line of the Anthropic PHP SDK. Pin it like this:

```bash
composer require "anthropic-ai/sdk:^0.61"
```

Once your Bedrock workload moves to Claude 4.7 or a later model, this reason for the pin goes away, since Bedrock accepts `2026-10-21` for those models.